**Reading `{"type": "stopped"}`**

`stopped` is a `result.type` that `workflow_run.status_ended` can carry in Claude Managed Agents (beta):

```json
{"type": "stopped"}
```

It appears when the agent stopped the workflow run (one execution of a multi-agent program it wrote) or when the session was archived. Nothing in the event distinguishes the two, and client code should not assume that they are the only possible causes.